After correcting which field Ping sent to Claude as the email, a school district's technician waited overnight for the routine update and told teachers to try again. They were still blocked.

An incremental sync does not update existing records after an attribute mapping changes, so a full restart of the provisioning cycle is required. In PingOne, he triggers a full provisioning cycle from the Claude app's provisioning settings; disabling and re-enabling provisioning may be needed to force a complete re-push. In PingFederate, he triggers a full sync in the outbound provisioning channel and checks the provisioning logs for the new values. In both products, he should see the updated emails in the logs before asking anyone to retry login. This step matters for Claude Enterprise plans and Console organizations that use SCIM provisioning.